**Replacing a shared key with each person's own login**

Santiago maintains an in-house proxy for a biology lab. Everyone shares one key, so he can't tell whose requests are whose. He wants researchers to log in with their work accounts instead.

In Claude Desktop on third-party (3P), the object `inferenceGatewayOidc` (since version 1.6889.0) defines an external identity provider for gateway sign-in. It is used with `inferenceCredentialKind` set to `interactive`, and the app sends the user's token from that issuer to the gateway as the Bearer credential.

Santiago must make the gateway check the token's audience, the `aud` claim. Otherwise it accepts any token from his tenant.

The key is deprecated: once every desktop in the fleet is on a release that reads them, he should use `inferenceIdpOidc` with `inferenceCredentialKind: "external-idp"`. The original key keeps working, and no end date has been set.